A coffee bean retailer notices that Claude predicted his house blend's run-out date from last week's fast sales but sized the reorder from the slower four-week pace, and he wonders whether that is a mistake. According to the inventory-planner skill in Anthropic's small-business plugin, the asymmetry is deliberate.

The run-out date uses `stockout_velocity`, the higher of the 7-day and 28-day daily sales rates. The skill holds that stockout dates should be pessimistic: being early costs a little carrying cost, while being late costs the sale and sometimes the customer.

The order quantity uses `sizing_velocity`, the 28-day rate. The skill holds that reorder quantities should be sober, because sizing 60 days of stock off a one-week spike buries cash. The warning about his blend therefore comes early, while the order follows the longer trend.